**Default access for a synced plugin marketplace**

**Default access** is a choice in the **Sync from GitHub** dialog, which an Owner uses in claude.ai **Organization settings** to add a plugin marketplace from a private or internal github.com repository. It sets the availability that the plugins in that marketplace start with. The Owner picks it just before selecting **Create**, which adds the marketplace and begins the first sync.